**Q: I want Claude to add a few more quarters to a financial model someone else built. Will it rebuild everything in its own style?**

No. When you ask Claude to extend an inherited spreadsheet model, it follows the patterns and conventions of the original author, so the file remains coherent. In Claude Academy's worked example with a SaaS revenue model, that included keeping the color coding from the workbook's Legend tab. Claude also comments any new formulas it adds, which gives you an explanation of the extended logic inside the file. State the intent in your prompt, as the example does when it asks Claude to extend the model through Q3 2026 "following Marcus's patterns," Marcus being the model's original author.